The `--check-integrations` flag of the cold-start-interview skill, in the ip-legal plugin of Anthropic's claude-for-legal repository, re-checks which connectors are available. A user who sets up an integration after onboarding runs:

```
/ip-legal:cold-start-interview --check-integrations
```

The skill says that features whose connector is missing "fall back to manual gracefully instead of failing silently," and that features needing a configured connector will work.